You might set a large auto-compact window in Claude Code, step away, and come back to a conversation that was compacted well short of that size. The size you set doesn't stop Claude Code from compacting a conversation that sits idle. Preventing it means turning off idle compaction, and the setting that controls this behavior is `idleCompaction`.